Self-hosted sandbox workers need their own place on an organization's IP allowlist. The allowlist, a beta feature of Claude Platform and Claude Enterprise organizations, denies covered requests from public addresses that aren't listed. If your organization uses self-hosted sandboxes, add the public IPv4 and IPv6 addresses of the workers along with your data centers, CI systems, offices, VPNs and proxies, and do it before turning the list on.